Boards and a chart on a page meant for printing are part of what a user gets back after pasting a finished chess game for review with one Claude plugin. Alongside that page, Claude explains which moves were blunders and which moves would have been stronger. These outputs are described in the Claude marketplace listing for the plugin named Chess Analysis.